A knowledge manager is preparing a lunchtime training session and needs to explain, in order, what happens when a colleague looks for community-built legal skills. The registry-browser skill of the Legal Builder Hub plugin, in Anthropic's claude-for-legal repository, states its purpose in three words: "Search, preview, decide." Its workflow has five steps.

1. Fetch the index of each watched registry, meaning each skill collection on the watchlist.
2. Search by matching the query against skill names and descriptions.
3. Present the matches with their descriptions.
4. Preview a match by showing its full SKILL.md, the file that defines the skill.
5. Add a registry when the user has a URL that is not yet on the watchlist.

The fifth step applies only when someone brings a new registry URL.